**Enterprise Search plugin: questions and answers**

*How is Enterprise Search installed?*
Anthropic's Enterprise Search plugin takes two commands, run in this order:

```bash
claude plugin marketplace add anthropics/knowledge-work-plugins
claude plugin install enterprise-search@knowledge-work-plugins
```

*Can a search be written as an ordinary question?*
Yes. The plugin's Search Strategy skill performs query decomposition and source-specific translation, which means that it breaks a natural language question into targeted searches for each connected tool.

```
/enterprise-search:search what's the status of Project Aurora?
```

*Which filters does the search command support?*
The supported filters are `from:`, `in:`, `after:`, `before:` and `type:`. The plugin applies them across each connected tool's native query syntax.

*What happens if a question is ambiguous or a tool is unavailable?*
Both cases fall to Search Strategy. The skill handles ambiguity, and it falls back gracefully when sources, the plugin's word for connected tools, are unavailable.

*Is there a way to see recent activity without asking a specific question?*
The digest command does this. Adding `--daily` shows what happened today across all sources, while `--weekly` gives a rollup of the week grouped by project or topic.

```
/enterprise-search:digest --daily
/enterprise-search:digest --weekly
```

*What does a digest call attention to?*
It highlights three things: action items, decisions and mentions of the user. Activity is grouped by topic, which lets the reader skim for what matters.